**Is Anthropic's "Customer support agent" example just an FAQ bot? I need something that can also take an action for the customer.**

It goes further than an FAQ. The chatbot in that Claude Platform use-case guide has three jobs: it answers product questions, it stays on topic, and it generates quotes through tool use. Tool use here means that Claude sends a request to use a quote generation API tool, along with the details it collected from the customer, and then turns the tool's response into a natural reply.

The worked example is car insurance customer support. A customer asks about covering a new electric car, gets steered back after an unrelated question, and receives a quote. The quote step is the action-taking part you're looking for.